Certain connector behaviors can break the Autodesk Fusion calls used to build an internal estimating model. In Anthropic's Claude for Manufacturing plugin, the `rfq-to-quote` skill has Claude read about them at step 7, ahead of any Fusion call. The same reading documents three kinds of call: create-from-scratch, save-as-new and STEP import. It lives in the reference folder of `design-space-explore`, and `rfq-to-quote` points to it as `../design-space-explore/reference/cad-adapter.md`.